**What can our compliance team actually pull through the Compliance API under the unified HIPAA configuration, and how far back?**

In a Claude Enterprise organization with the unified HIPAA configuration, the Compliance API reads chat activity, and local Claude Code and Cowork sessions for up to 30 days. If your organization's retention period is shorter, that period applies instead. The API also reads cloud sessions.

Two conditions affect what you get. The Compliance API must be on for your organization. Claude Code sessions also aren't captured while you have zero data retention (ZDR) for Claude Code, and applying the configuration doesn't remove ZDR. Contact your Anthropic account team before changing anything if you want to switch.